**Q: I'm new to the S&P Global plugin. If I generate a tear sheet for our corporate development team, which part matters most?**

The Strategic Fit Analysis. The Corporate Development (Corp Dev) reference file in S&P Global's tear-sheet skill, found in the anthropics/financial-services repository, calls it the signature section of this tear sheet type. A Corp Dev tear sheet is a target evaluation profile for an internal team assessing a potential acquisition, and Strategic Fit Analysis is where it maps overlaps and complements between the target and the acquirer. It draws on Business Relationships data from S&P Capital IQ. The skill marks it as required and instructs Claude not to skip it or compress it.